**Decision guide: which machine and credential should dispatch Claude Code sessions from CI?**

This guide is for teams testing a Claude Code self-hosted environment, a public beta feature on Team and Enterprise plans in which cloud sessions run on your own runner image. The test creates a session with `claude -p ... --environment` and follows up with `claude -p ... --cloud`, so the machine running those commands needs a credential that can control cloud sessions.

*Candidate credentials*

- **API key (`sk-ant-xxxxx`)**: not accepted for either call.
- **Token from `claude setup-token`**: it lasts one year, but it is inference-only. It doesn't cover `user:sessions:claude_code`, the scope that grants cloud-session control.
- **Environment secret**: not accepted. It authorizes a runner to register with the environment and gives no right to create sessions.
- **claude.ai OAuth token from `claude auth login`**: this is what both calls authenticate with.

*Candidate machines*

If your CI jobs run on ephemeral runners, machines created for a job and then discarded, there is no long-lived CI token to give them today. The `user:sessions:claude_code` scope is capped server-side at 30 days. Move the `claude -p` step to a long-lived CI host instead.

If you have a long-lived host, sign in there interactively with `claude auth login` and run the test script on that machine. The sign-in must be repeated interactively before its earliest end date, because the refresh-token grant is capped at 30 days from the initial login.

If you need a machine-identity path that isn't bound to a human account, contact your Anthropic account team.